A sports-statistics site is about to send traces of its Claude-written match recaps to a monitoring vendor. The developer wants to control how long those traces last and who on staff can read them, and starts by looking for those options on the Anthropic side.

Those controls belong to the vendor. Adding an OpenTelemetry telemetry destination, the configuration naming where Claude API spans go, makes Anthropic send traces of the organization's Claude Platform activity to the third-party OTLP/HTTP endpoint (OpenTelemetry protocol over HTTP) that the admin specifies. This happens in accordance with the organization's provider terms and access controls.

Once delivered, the traces are held by the chosen service, outside Anthropic, under that service's retention and access controls. The developer therefore reviews retention periods and staff permissions in the vendor's product before saving the destination.